Claude Fable 5's vision improves on that of Claude Opus 4.8 in accuracy and often in output token use. Detailed screenshots, web applications, and dense technical images are interpreted with substantially higher accuracy, frequently with fewer output tokens spent. Poor-quality input has its own handling: Claude Fable 5 is trained to use bash and crop tools when an image is flipped, blurry, or noisy.